# Worked example: linking an external terminal to IntelliJ IDEA

Priya has the Claude Code CLI and the Claude Code JetBrains plugin installed, and she likes to run Claude Code in a standalone terminal. She wants to review its code changes in IntelliJ IDEA's diff viewer.

She starts in her IDE project's directory:

```bash
claude
```

Opening `/config`, she finds no **Diff tool** entry. That is expected, because the entry shows up only when Claude Code is connected to the IDE. Had she launched `claude` from the IDE's integrated terminal, all integration features would have been active already. From an external terminal, she connects by hand:

```text
/ide
```

She selects her IDE, and Claude Code answers `Connected to IntelliJ IDEA.` Now `/config` lists **Diff tool**, whose underlying setting is `diffTool`. Choosing `auto` sends diffs to the IDE; `terminal` would leave them in the terminal.

Next she highlights a method and asks Claude Code to simplify it. Her selection is shared automatically, as the current tab would be. If she wanted one file kept out of that sharing, she would add a `Read` deny rule for it.

The change opens in the diff viewer. Priya knows that Claude Code doesn't request diagnostics from the plugin on its own after edits, so she asks Claude to look at the IDE's errors. The way Claude reads inspection diagnostics, lint and syntax errors among them, is by calling the `getDiagnostics` tool.